# Lab exercise: how three Anthropic SDKs get their Bedrock credentials

**Goal.** Build clients for Claude Opus 4.6 (`global.anthropic.claude-opus-4-6-v1`) on Amazon Bedrock's `bedrock-runtime` endpoint and compare what each constructor is given.

**Setup.** Verify your AWS credentials with `aws sts get-caller-identity`. For PHP and Ruby, install the last major SDK version before API version `2026-10-21`; models numbered 4.6 or lower don't support that version on Bedrock, and sending it can cause a 400 error.

**Part A: explicit values in PHP.** Four named arguments go to `withCredentials`:

```php
<?php

use Anthropic\Bedrock;

$client = Bedrock\Client::withCredentials(
    accessKeyId: getenv('AWS_ACCESS_KEY_ID'),
    secretAccessKey: getenv('AWS_SECRET_ACCESS_KEY'),
    region: 'us-west-2',
    securityToken: getenv('AWS_SESSION_TOKEN'),
);
$message = $client->messages->create(
    maxTokens: 256,
    messages: [['role' => 'user', 'content' => 'Name a river.']],
    model: 'global.anthropic.claude-opus-4-6-v1',
);
echo $message->content[0]->text;
```

**Part B: no arguments in Ruby.**

```ruby
require "anthropic"

client = Anthropic::BedrockClient.new
message = client.messages.create(
  model: "global.anthropic.claude-opus-4-6-v1",
  max_tokens: 256,
  messages: [{role: "user", content: "Name a river."}]
)
puts message.content.first.text
```

**Part C: a builder in Rust.** The default AWS providers supply credentials, for example from `~/.aws/credentials` or from `AWS_ACCESS_KEY_ID` and `AWS_SECRET_ACCESS_KEY`:

```rust
use anthropic::platforms::bedrock;

let client = bedrock::ClientBuilder::from_env()
    .region("us-west-2")
    .default_header("anthropic-version", "bedrock-2023-05-31")
    .build()?;
```

**Check your understanding.**

1. Which PHP argument carries the session token? It is `securityToken`.
2. Why does the Rust builder set a header? Models numbered 4.6 or lower require `anthropic-version` to be `bedrock-2023-05-31`.
3. Where is the reply text? PHP exposes it as `$message->content[0]->text`, and Ruby as `message.content.first.text`.
4. How would a bearer token replace AWS credentials? Put it in `AWS_BEARER_TOKEN_BEDROCK`, which the SDK consults while resolving credentials from the environment, or pass it to the client.